# Handoff plan: Console admin and AWS admin duties for Safety Case delivery

Getting Transcripts and Safety Cases in front of a review team involves two separate jobs. This plan covers a Claude Platform workspace on Enterprise Frontier Safeguards (EFS, in beta) whose customer-owned storage is an Amazon S3 bucket able to receive those files.

## Job 1: Claude Console

On the workspace's Data retention page, set **Safety Case and Transcript storage** to the bucket already chosen under **Sealed Safety Data storage**. A successful save doesn't prove that a mismatched choice works, since a different bucket might not receive the files. Anthropic verifies at save time that the bucket is set up for Transcripts and Safety Cases. If it refuses the bucket, the save stops as a whole.

## Job 2: AWS IAM

Reviewer access comes from the policies of your own IAM users. Nothing that the EFS setup file created needs to change.

| Need | Action | Scope |
| --- | --- | --- |
| Open files | `s3:GetObject` | Allowed prefixes |
| List files | `s3:ListBucket` | The bucket, with an `s3:prefix` condition limited to the allowed prefixes |
| Decrypt | `kms:Decrypt` | The bucket's key |
| Earlier versions (optional) | `s3:GetObjectVersion`, `s3:ListBucketVersions` | Same limits |

The allowed prefixes are `transcripts/` and the four review prefixes: `review-cases/`, `review-responses/`, `review-summaries/` and `review-notices/`.

## Sign-off

- The Console admin confirms that both storage settings show one bucket name.
- The AWS admin confirms that no reviewer policy grants S3 access to a prefix outside the five listed.
- The AWS admin confirms that the listing permissions carry the prefix limit.